A quality engineer reviewing two heat-treat quotes notices that one never mentions the change notification requirement, while the other objects to a requirement in writing. She needs to know whether silence counts as agreement. The supplier-quote-request skill of Claude for Manufacturing says it does not. A clause that a bid is silent on is "not stated", which means neither accepted nor refused. A clause that a bid takes exception to is open until the buyer accepts the exception. One of the four prerequisites for the status "ready for buyer review" is that every mandated clause and the spec are accepted as written, so either case keeps the bid "provisional". The skill has Claude name the open item, for example "Valley: provisional, change notification clause not stated", so the engineer can see which clause each bid still leaves open.